**Q: Rotation flips Monday morning and I keep forgetting the write-up. Can Claude Cowork just do it automatically every week?**

Yes, make it a scheduled task. In Claude Cowork, either type `/schedule` in the prompt or open Scheduled in the sidebar. This example produces the handoff brief at each rotation change:

```
/schedule Every Monday at 9am, run /standup over the prior 7 days of pages, #support-escalations, and prod deploys, write the handoff to Platform/Oncall/<week>.md, and post it to #oncall.
```

`/standup` is the Engineering plugin skill that generates an update from recent activity, and you can customize it for your team's handoffs first. Once the task is active, the brief gets written at the end of every rotation, whether you remembered or not.